`desktopMcpServersListScope` decides where an organization's managed MCP lists, `allowedMcpServers` and `deniedMcpServers`, apply to servers that users add to Claude Desktop. Without it, Claude Desktop v5.1231.0 or later applies both lists in local Code tab sessions and leaves Chat and Cowork unchecked. With it, an administrator can extend the check of `claude_desktop_config.json` servers to Chat and Cowork, or have local Code tab sessions apply the denylist alone. The key belongs in managed settings sources only.